**I've got a personal Google login and a work one. Which does Claude use when it shows my Doc beside the chat, and why is the desktop app asking me to sign in?**

The pane where Claude edits Google Docs, Sheets, and Slides live needs a Google session to display your file, and how it gets one depends on the platform. Claude on the web uses whichever Google account is already signed in to your browser. Claude Desktop asks you to sign in to Google inside the pane, which explains the prompt you're seeing.

If the account in the pane isn't the one you connected to Claude, Claude tells you about the mismatch and offers to switch.